With her proof finally written, a teacher drafting solutions for a school contest wonders what to do before handing it in. The solver heuristics of Anthropic's math-olympiad plugin (solver_heuristics.md) end with a "Look Back" phase, applied after a proof exists, that asks four questions.

Can the result be checked? Plug in small cases and see whether n=3 gives what the formula says. Can it be proved differently? A second proof is a verification and is often shorter. Is the bound tight? If the proof shows ≤ N and the answer is exactly N, find the extremal case; failing to find one means the bound might be loose. What was actually used? Sometimes a proof needs fewer than all the hypotheses, in which case the real theorem is stronger.